**Got a 400 attaching a file to a self-hosted Managed Agents session. Are resources unsupported?**

Most are. A self-hosted environment in Claude Managed Agents (`config.type: "self_hosted"`, where tools execute in your own container) accepts exactly one resource type: `memory_store`. Attaching a `file` or a `github_repository` resource fails with a 400 and this message:

```
Environment env_... is a self-hosted environment. `resources` are not supported with self-hosted environments.
```

The wording sounds like a ban on every resource, but memory stores are the exception. For files and repositories, remove them from the resources, pass pointers with `sessions.create(metadata={...})`, and have your orchestrator fetch or clone them ahead of dispatch.